**Q: I administer a Claude apps gateway for Claude Code, with our own proxy sitting behind it. The proxy can't tell which person generated which spend. Is there a way to pass that along?**

Use the apps gateway setting `forward_user_identity`, which Claude Code 2.1.233 added on August 14, 2026. When enabled, it sends the signed-in user's identity as headers, so that a proxy behind the gateway can attribute spend per user.

Two conditions apply. First, the setting is opt-in, so you need to turn it on before the identity headers are sent. Second, it was added for Anthropic upstreams, so confirm that the upstream you want attributed is an Anthropic one.